After the IT group rebuilt a shared Linux machine over the weekend, Hana, a bioinformatics analyst, reopened her SSH session to it in the Claude Code Desktop app. The app reported `Claude Code is missing on the remote host`. She began drafting a ticket asking an administrator to put the program back.

The Desktop app has its own recovery step for this case. In an SSH session, selecting **Try again** reinstalls Claude Code on the remote machine, and sending the message again does the same thing. The related error `Couldn't start Claude Code on the remote host` has the identical fix. For either wording, Hana selects **Try again** or resends what she typed, and that action triggers the reinstall on the remote machine.